Readers looking for official Zero Trust guidance can turn to publications from three governments. In the United States, NIST.gov has SP 800-207, NSA.gov has the Zero-Trust Implementation Guides (ZIGs), and CISA.gov has the Zero Trust Maturity Model. The UK document, at NCSC.gov.uk, is "Introduction to Zero Trust," while Australia's homeaffairs.gov.au offers "Guiding principles of Zero Trust." All five appear in a country-by-country table in Anthropic's guide "Zero Trust for AI Agents."